"Context engineering: memory, compaction, and tool clearing" is a comparison recipe in the Claude Cookbook, written by Isabella He and dated March 2026. It looks at the three context engineering strategies named in its title as they apply to long-running agents. For each one it explains when the strategy applies and what it costs, and it also covers how the strategies compose. The recipe is tagged Tools and Agent Patterns.